A ticketing site for music festivals uses Claude Sonnet 5.5 to answer lineup questions. Most months are quiet, so the team pays per use. Ahead of the summer on-sale, the developer asks whether throughput can be arranged in advance and whether the location setting matters.

For pay-as-you-go traffic, Claude Models on Google Cloud (Google managed) imposes no endpoint restriction: global, multi-region and regional endpoints all accept it. The separate option to look for is provisioned throughput, and which endpoint types offer it is determined per model.

To check, the developer opens Google Cloud's "Anthropic's Claude on Google Cloud models" documentation (https://docs.cloud.google.com/gemini/platform/models/partner-models/claude) and follows it to the page for Claude Sonnet 5.5. That page shows the endpoint types with provisioned throughput. For this model only global and multi-region are candidates at all, because regional endpoints serve Claude Sonnet 4.6 and earlier models only.